To make Claude speak and listen in a different language during voice mode, a user goes to Settings > General rather than to the display language menu. Within those general settings the user looks for Voice, then Language, and picks the desired language. The full path to this voice mode control is Settings > General, then Voice > Language.